A podcast-editing service plans to start every show-notes job with no spending limit, then clamp one on if a job runs long. That design does not work in Claude Managed Agents (beta). Each job is a session, and a session's spending cap is its `budget`, with the amount in cents ("500" is $5). A budget can never be added after the session is created, so a job that needs a cap must receive it in CreateSession (`POST /v1/sessions`).

Later, UpdateSession (`POST /v1/sessions/{session_id}`) can remove the cap with this body:

```json
{"budget": null}
```

Removal is one-way: that session cannot get a budget back. To loosen a limit while keeping one, the service raises the cap instead, to a value that exceeds the list cost already consumed. Raw HTTP requests send `anthropic-beta: managed-agents-2026-04-01`.